**Do I have to wait for Claude to finish before filing a bug?**

*My habit in Claude Code is to let the response finish before typing `/bug`, since it gets queued anyway. Also, isn't `/bug` just another name for `/feedback`?*

Both beliefs describe older versions. In Claude Code v2.1.232 and later, running `/bug` while Claude is responding opens its dialog immediately. Before v2.1.232, Claude Code held the command in a queue until the turn finished, which is the behavior you remember.

As for the naming, `/bug` and `/share` were aliases of `/feedback` before v2.1.212. Today `/bug` is the command for reporting a bug or sharing your conversation, and `/share` is its alias.